`ANTHROPIC_FOUNDRY_RESOURCE` and `ANTHROPIC_FOUNDRY_API_KEY` connect the `ant` CLI to Claude in Microsoft Foundry. The first names the resource that receives requests (the `--foundry-resource` flag does the same), and the second holds a key from the Foundry portal.

```sh
export ANTHROPIC_FOUNDRY_RESOURCE=my-resource
export ANTHROPIC_FOUNDRY_API_KEY=...
ant messages create \
  --max-tokens 1024 \
  --message '{role: user, content: "Hello, Claude"}' \
  --model claude-opus-5-6
```

On Foundry, the value of `--model` is a deployment name. A deployment's name defaults to the model ID, as with `claude-opus-5-6` here.